**Outbound and inbound halves of the Zoom plugin's orchestration design**

In the Zoom plugin for Claude, the guide that combines meeting creation, webhooks and OAuth refresh has one side that calls Zoom and one side that Zoom calls. Its skill chain opens with `zoom-general`, which classifies the request, and the other three skills divide between the two sides.

| | Outbound (app to Zoom) | Inbound (Zoom to app) |
|---|---|---|
| Skills | `zoom-oauth` for token brokerage and refresh control, then `zoom-rest-api` to create the meeting | `zoom-webhooks` to receive real-time updates |
| First component | `TokenBroker`: central access token cache plus refresh lock | `WebhookIngress`: signature validation, URL validation, event enqueue |
| Second component | `MeetingService`: REST calls using the broker | `ProjectionWorker`: applies events to meeting state |

Each side has a mechanism of its own.

On the outbound side it is the refresh lock. `TokenBroker` keeps a promise named `refreshing` in its state. When `getToken()` needs a new token, it launches `refresh()` only if no refresh is under way. Anyone else who needs a token in the meantime receives that same promise, and a `.finally()` handler resets the field when the refresh settles.

```ts
if (!this.state.refreshing) {
  this.state.refreshing = this.refresh();
  this.state.refreshing.finally(() => { this.state.refreshing = undefined; });
}

return this.state.refreshing;
```

On the inbound side it is URL validation. When the event is `endpoint.url_validation`, the `handleWebhook` function reads `payload.plainToken` and derives `encryptedToken` as the hex digest of an HMAC-SHA256 over `plainToken`, keyed with the webhook secret. It replies with the JSON object `{ plainToken, encryptedToken }`. This branch is placed before signature verification, so it returns without reaching that check.